**What an empty `default_config` means for each kind of toolset**

Leaving a permission policy unset is still a choice. In the beta of Claude Managed Agents on Amazon Bedrock, a toolset whose `default_config` names no policy receives one by default, and the default differs by toolset.

**The agent toolset**, which holds the built-in tools, gets `auto`. Where `auto` isn't available, it gets `always_ask`. Both policies can make a call wait for approval, and this has a consequence for client code. On the Claude API the agent toolset's calls don't wait by default, so a client brought over from there may have no path for a waiting call. It needs one: either answer the confirmation request, with one confirmation in each request, or interrupt the session.

**An MCP toolset** follows the same rule, `auto` with `always_ask` as the fallback. On Amazon Bedrock an MCP server is an AgentCore Gateway, referenced by Amazon Resource Name (ARN) and not by URL, and the gateway stores the tools' credentials and assigns their names. The toolset's policy extends to tools that the gateway gains later. Accepting `auto` today therefore means that a tool added next month can run without approval.

**The memory toolset**, `memory_toolset_20261030`, gets `always_allow`. Adding it to the agent's tools is how an agent uses a memory store on Amazon Bedrock, where stores are not mounted as directories. Under the default, both writes and deletes go through unapproved.

To require a person's approval for a toolset's calls, set this value in the toolset's `default_config.permission_policy` and in each `configs` entry that names another policy:

```json
{"type": "always_ask"}
```